**Common organizational uses of MCPB**

MCPBs (MCP Bundles) are `.mcpb` archives that install a local MCP server in Claude Desktop, where the server runs on the user's machine over stdio. Organizations commonly build them for three purposes:

- as secure proxies to internal MCP servers
- for access to internal documentation
- to connect development tools

In these uses the organization preserves its security architecture while making the connection.